**How do I see whether a tool call actually went through my MCP tunnel?**

Search the `mcp-proxy` log of the Claude Enterprise MCP tunnel install for `request completed`. After a member asks Claude in claude.ai to use one of the connector's tools, run the command within 2 minutes, since it reads only that window.

On Helm:

```bash
kubectl -n mcp-tunnel logs -l app.kubernetes.io/component=gateway \
  -c mcp-proxy --prefix --tail=-1 --since=2m | grep "request completed"
```

On Docker Compose, from the install's deployment directory:

```bash
docker compose logs --since 2m mcp-proxy | grep "request completed"
```

Use the cluster context, name, and directory of the install that you are checking. If it has an install name other than `mcp-tunnel`, put that name in the command.